**Can I see a workspace's geography settings through the Claude API, or is there just one region field somewhere?**

There are three geo fields, grouped in one nested object. Call Get Workspace (`GET /v1/organizations/workspaces/{workspace_id}`) and read `data_residency` in the returned `Workspace` object. It contains `allowed_inference_geos`, `default_inference_geo` and `workspace_geo`. Anthropic's sample response fills them in like this:

```json
{
  "data_residency": {
    "allowed_inference_geos": "unrestricted",
    "default_inference_geo": "global",
    "workspace_geo": "us"
  }
}
```

In that sample, `allowed_inference_geos` is `"unrestricted"`, `default_inference_geo` is `"global"` and `workspace_geo` is `"us"`. Those are example values, so read your own Workspace's response to find its actual settings.